**Someone walk me through the mechanics: if the sandbox never sees my service token, how does the agent's command authenticate? This is self-hosted Claude Managed Agents.**

An environment variable credential gives the sandbox a placeholder where the secret would be. The agent's command sends its request as usual, and that request passes through `cma-egress`, the egress gateway: a proxy from the release archive that sits between your sandboxes and the internet. For requests bound for a host that the credential lists, the gateway puts in the real value.

All of this depends on the gateway running. It's off by default, and your server accepts environment variable credentials only once you've turned it on.